A cost buildup labelled as supplied rather than sourced signals that its material prices and rates were asked for directly instead of being read from a system. That label goes on the entire buildup when NetSuite or Infor M3, the plant's ERP, is unavailable, since standard cost, actual cost and purchase-price history are then all absent. The instruction to Claude comes from quote-build, the make-to-order quoting skill in Anthropic's Claude for Manufacturing plugin.